Temper, Datadog's kernel for agent-written specifications, describes each capability with three contracts. The behavior contract lists the states, transitions, preconditions and safety properties that must hold. The data contract gives the entity types, their properties and the actions each type supports, published in machine-parseable form so an agent can discover the full API without documentation. The authorization contract is default-deny with scope-based approval, and denials are recorded as pending decisions that a human can approve and hot-load into the policy engine.